Midway through a task, a freelance web developer sees Claude Code stop and ask about a connection to a client's staging server. He needs that server today and hasn't listed it anywhere.

This comes from Claude Code's Bash sandboxing, which limits the hosts, meaning websites and servers, that Claude's shell commands can connect to. In the Manual permission mode, a sandboxed command that tries to reach a host he hasn't allowed can bring up the **Network request outside of sandbox** prompt. Choosing **Yes** allows that host for the session.

He should read the host name before answering. A command can send anything it reads to an allowed host, so broad hosts such as `github.com` are best avoided. Hosts he wants allowed ahead of time go in `sandbox.network.allowedDomains` in `~/.claude/settings.json`.